**Where is the final token count for a streamed response?**

*We log output tokens for every Claude API request. With streaming in the Ruby SDK, where should I read the final number?*

Take it from the accumulated message, the complete message that the stream helper returns once streaming has finished. Its `usage` holds the final figures, and `output_tokens` is the count you want.

```ruby
stream = client.messages.stream(
  model: :"claude-opus-5-6",
  max_tokens: 64000,
  messages: [{ role: "user", content: "Write a haiku" }]
)

stream.text.each { |text| print(text) }

message = stream.accumulated_message
puts message.usage.output_tokens
```

Since `stream.accumulated_message` waits for the stream to end, `message.usage.output_tokens` reflects final usage. You can still display text live first, as the example does.